**I switched an agent from `coordinator` to `multiagent_20261001` and sent only the subagents. Now new sessions have workflows on, and older sessions act as if nothing changed. Bug?**

Both behaviors are expected in Claude Managed Agents (beta). A change of type replaces the whole `multiagent` block, and any member you leave out takes its default. For `workflows` (agent-written programs that run many agents in the background) the default is enabled, and `subagents.inline_agents`, which lets the agent define its own helpers, also defaults to on.

Send the complete block in one `agents.update()`, spelling out every member you care about, such as `workflows: {"type": "disabled"}` if you want them off.

Existing sessions keep the old block. To see the new configuration in action, create a session after the update.